One teammate exports an API key, another exports an auth token, and a third has logged in from the command line. Can all three run the same Java code against the Claude API? They can, since the Anthropic Java SDK has one call that accepts any of those setups: the `ANTHROPIC_API_KEY` environment variable, the `ANTHROPIC_AUTH_TOKEN` environment variable, or a profile made by `ant auth login`. That call is `AnthropicOkHttpClient.fromEnv()`.

```java
// ANTHROPIC_API_KEY, ANTHROPIC_AUTH_TOKEN, or an `ant auth login` profile
AnthropicClient client = AnthropicOkHttpClient.fromEnv();
```